Claude Managed Agents is an offering on the Claude Platform that, in Anthropic's description of a Code w/ Claude 2026 session, handles a layer of work that agent developers previously did themselves. Anthropic names four parts of that work: secure infrastructure, state management, permissioning, and reworking agent loops for every model upgrade. By its account, building agents used to mean spending development cycles on those four tasks, and Managed Agents now handles them on the developer's behalf.